**Reviewing a PR that treats the first item of `response.content` as Claude's answer. Should I flag it?**

Flag it. In the Messages API, Claude's reasoning is returned in thinking blocks, and those sit ahead of the answer. The first block is therefore not always the answer, and code that picks by position can break whenever Claude thinks. Suggest selecting by block type, as in this Python SDK loop:

```python
for block in response.content:
    if block.type == "text":
        print(block.text)
```

The loop reads `block.text` only on blocks whose type is `"text"` and passes over the `"thinking"` ones. It behaves correctly whether or not a given response opens with a thinking block.